Daily runs suit high-volume teams, monthly runs are an option for small teams, and weekly is the default for scanning contract renewal deadlines with Anthropic's template. The timing has to be configured in the workflow engine of the team that deploys the agent, because the cookbook contains no scheduling of its own. This guidance is from the README of Renewal Watcher in the anthropics/claude-for-legal repository.